The Claude Office add-in uses certain HTTP headers for its own auth and protocol negotiation, so it does not let an admin's custom headers replace them. Any `anthropic-*`, `x-amz-*` or `x-goog-*` header counts as reserved, and so do `Authorization`, `x-api-key`, `Content-Type`, `Host`, `Content-Length`, `User-Agent` and `Cookie`. If one of these appears in `inference_headers`, the JSON object of extra headers sent to the gateway, the add-in drops it silently. For the headers it does pass along, the add-in regards the values as opaque.